**Large language models: technological foundations**

Large language models (LLMs) like Claude were made possible by a combination of developments. The first is algorithmic breakthroughs, of which the transformer architecture is an example. The second is vast training datasets, and the third is powerful computing. Claude Academy's "Generative AI fundamentals" lesson presents these as the technological journey that led to LLMs.